Priya maintains an internal dashboard that tracks her company's bulk translation jobs on Claude. She added a Stop button, and a tester filed a bug: after clicking it, the job does not end at once, and a few more translations finish.

This is expected behavior in the Claude Message Batches API. Calling `POST /v1/messages/batches/{message_batch_id}/cancel` initiates cancellation, and the Message Batch then enters a `canceling` state. While the batch is in that state, the system may complete any requests that are in progress and non-interruptible. Cancellation is finalized after that.

Priya's dashboard should therefore treat `canceling` as its own stage, labeled something like "Stopping", and should accept that some translations may still complete. The number of requests that were canceled appears in the batch's `request_counts`.